# How to review update settings for Claude Desktop v3.6556.1

Claude Desktop v3.6556.1 (2026-10-22) touched three parts of update handling in managed configuration. Managed keys have an MDM name, used for plist or registry deployment, and a JSON shape, used for a local file or bootstrap remote configuration.

**1. Decide on restart enforcement.** The release added two keys for updates that are already installed. The boolean `installedUpdateEnforcementEnabled` is described as "Restart to apply installed updates", and the integer `installedUpdateEnforcementHours` is the installed-update enforcement window. A deployment that uses JSON places both under `autoUpdate`, replacing each placeholder with a value of that type:

```json
{
  "autoUpdate": {
    "installedUpdateEnforcement": {
      "enabled": "<boolean>",
      "enforcementHours": "<integer>"
    }
  }
}
```

**2. Tell users about the relaunch offer.** The behavior of `disableAutoUpdates` changed in this release. When a newer version is installed while Claude is open, the app began offering to relaunch into it. The change covered macOS, Linux, and the MSIX package on Windows.

**3. Work out which host the update checks use.** Look at `bootstrapUrl` and `bootstrapEnabled` before `updateViaUpdatesHost`. Where `bootstrapUrl` is on `config.claude.com` and `bootstrapEnabled` is not off, v3.6556.1 sent update checks to `releases.claude.com` whatever `updateViaUpdatesHost` says. Both conditions must hold for the key to be overridden. Releases before v3.6556.1 use `releases.claude.com` only with `updateViaUpdatesHost` on, so turn the key on if older devices should check the same host.